**I'm new to Bedrock. Our app calls Claude through `bedrock-mantle`, and we're getting ready to offer customers zero data retention. Where do I set the retention mode for that endpoint?**

Open [AWS's data retention guide](https://docs.aws.amazon.com/bedrock/latest/userguide/data-retention.html) and find the request under "Set account-wide data retention in a specific Region". Send it with the mode `none`, which tells Amazon Bedrock to block any model that would store requests or responses.

The `bedrock-mantle` endpoint has a setting of its own, separate from the one on `bedrock-runtime`. Send the request in each AWS region that you use, and only for accounts that have zero data retention (ZDR). Beforehand, confirm that each model's `allowed_modes` includes `none`, and don't change the mode if the account or project serves Claude Fable. Projects with their own mode need the change too.